Adding 19 blocks in a turn keeps the previous cache entry reachable; adding 20 does not. From an entry at block 15, a Claude Messages API request with its only `cache_control` breakpoint on block 35 examines blocks 35 down to 16 and stops one short, so nothing is read from the cache. The cutoff comes from the 20-block lookback window of Claude prompt caching, which counts the breakpoint as its first position. On the Claude API, a run of consecutive `tool_use` blocks or of consecutive `tool_result` blocks counts as a single position.